**Why a client's result for a custom tool call can have no effect**

A result sent by the client changes nothing when the server has refused the call, since the server itself closes such a call with an error result. The agent carries on afterward, and the client does not run the tool. For custom tools declared in `tools.custom` on the Anthropic Terraform provider's `anthropic_beta_bedrock_agent` resource (a Managed Agents agent on Amazon Bedrock), this is the behavior when the permission decision for that id is deny.